Priya built a small shipment-tracking widget that appears inside Claude conversations, and it shows up as a solid rectangle. She assumes Claude paints a panel behind embedded content and starts hunting for a setting to switch that panel off.

There is no such panel to remove. Her widget is an MCP App, and Claude renders MCP Apps inside a sandboxed iframe. Every frame between the widget and the chat surface already has a transparent background, so the conversation shows through as long as the app's own document doesn't paint over it. The place to look is her own HTML and resource. She leaves the backgrounds of `<html>` and `<body>` transparent, declares `color-scheme` in the document head so that the browser adds no opaque backdrop, and requests a borderless frame with `prefersBorder: false` in the UI resource's `_meta.ui` object.